**A delete command that never returns**

The operator of a code-review bot, built on self-hosted Claude Managed Agents on Kubernetes, deletes a compromised session's sandbox pod. The terminal prints `deleted` and then sits there. He worries that interrupting it will undo the delete.

Pressing Ctrl+C leaves the delete in effect. The pod's code may still be running, though, so he joins the procedure for a `Terminating` pod at its third step, ending the processes. The pod's name is `${POD:-$SANDBOX}`, from the variables he set when looking up the pod and the sandbox:

```bash
kubectl -n cma exec "${POD:-$SANDBOX}" -c worker -- \
  /bin/sh -c 'kill -KILL -1'
```

He then lists the sandbox pods to check that this one no longer shows `Terminating` and force-stops the session's work item, its entry in the environment's queue. If the pod persists, he decides whether to power off the node. Finally he revokes and replaces credentials.